An accounting-software vendor already uses its own encryption keys with Claude, held in its key management service (KMS). Its alert receiver crashed overnight, and the morning engineer can't tell whether a warning about a refused key was lost. He considers auditing every KMS setting by hand.

A shorter procedure exists for organization webhooks, the Claude API beta whose encryption key events report that a KMS keeps refusing a customer-managed encryption key, or that the key works again. Anthropic doesn't announce dropped events, so after an outage he should confirm that the endpoint's `state` is `enabled`, list the organization's keys, and validate each one.

For a key that produced no event, a validation result of `success` ends the check. He needs to look further at that key only if Messages API requests are failing.